**Q: Checking my understanding of Zoom Video SDK on Android: the session name and user name are produced by my app at runtime, not copied from a credentials page. Correct?**

Correct. The partner-built Zoom plugin in Anthropic's knowledge-work-plugins repository has a Video SDK Android environment variables reference, and it marks both values "Runtime" in its Required column.

`VIDEO_SDK_SESSION_NAME` is the session/topic id, and it is generated by your app workflow. `VIDEO_SDK_USER_NAME` is the display name used in the session, and it is generated from the app user profile. Neither is listed as coming from Zoom Marketplace. In that reference, only `ZOOM_VIDEO_SDK_KEY` and `ZOOM_VIDEO_SDK_SECRET` are found there, under Video SDK app -> App Credentials.